**What governs a workflow launch when no approval prompt is shown**

Deny rules, ask rules, and `dontAsk` mode affect whether a Claude Code dynamic workflow (a script coordinating many subagents) can start under `claude -p` or from an Agent SDK application. Neither of those environments shows the workflow approval prompt with its list of planned phases. Claude Code treats the launch like any other tool use in the session and runs its regular permission evaluation on it. The call being evaluated is the Workflow tool call.